**Giving access versus receiving it**

Mei runs sales enablement at an insurance broker. Her training group needs extra access for a quarter, and she must also extend extra access to some regional groups, then undo both afterwards.

The Zoom Revenue Accelerator API handles additional team access in two directions, each with its own path:

```
POST   /zra/team/{teamId}/access/granted-from  AddSharedFromTeams
DELETE /zra/team/{teamId}/access/granted-from  DeleteSharedFromTeams
POST   /zra/team/{teamId}/access/granted-to    AddSharedToTeams
DELETE /zra/team/{teamId}/access/granted-to    DeleteSharedToTeams
```

On `granted-from`, POST grants additional access to the current team and DELETE removes additional access from it. On `granted-to`, POST grants additional access to target teams and DELETE removes it from them. The names on the right are operation IDs in Zoom's OpenAPI document. All four appear in the Revenue Accelerator reference of the Zoom plugin in `anthropics/knowledge-work-plugins`, on base URL `https://api.zoom.us/v2`.